**Q: I put `"disableAutoMode": true` in my Claude Code settings.json. Is that the right way to write it?**

No, that key isn't a Boolean. Its type is the string `"disable"`, so the entry should read:

```json
{
  "disableAutoMode": "disable"
}
```

Claude Code also accepts the same key nested inside the `permissions` object, where it is called `permissions.disableAutoMode`:

```json
{
  "permissions": {
    "disableAutoMode": "disable"
  }
}
```

The key is unset by default. Once it is set, auto mode leaves the `Shift+Tab` cycle, and sessions that would have started in auto mode start in `default` mode.